**Q: What's a skill in Claude Code, and how does it differ from the reference material an analytics agent already has?**

A skill in Claude Code is a folder of markdown that the agent reads on demand. Anthropic's data team, in its June 2026 article on self-service analytics with Claude, separates two kinds of knowledge. Sources of truth, the reference surfaces an agent consults to navigate a data warehouse, are its declarative knowledge, such as what a metric means. A skill is its procedural knowledge: which sources to consult and in what order, how to navigate ambiguous data, and what a finished analysis looks like.